**Q: The shared client-library rules in anthropic-sdk-rust say not to reject a response the SDK could hand to the user. So the Rust SDK never checks replies?**

That isn't the case for generated types. The repository's CLAUDE.md says that in the Anthropic SDK for Rust a reply is checked when it is read, since a plain field can't say that nothing came. For the generated types, this takes the place of the shared rule against rejecting a response.

Helpers, the hand-written public code built on the generated client, add no checks of their own, and a long-running helper reads leniently. One case has special handling: a field that the spec makes required on an already released type goes in `kept_optional`.